Noor copied her project's folder path from Windows, single backslashes and all, and pasted it into the settings that connect her Ruby server to Claude for Desktop. A teammate on a Mac typed only `weather` in the same spot. Both entries need fixing.

In `claude_desktop_config.json`, the `cwd` field of a Model Context Protocol (MCP) server entry must hold the absolute path to the project directory. Running `pwd` on macOS or Linux, or `cd` in Windows Command Prompt, from inside that directory prints it. On Windows, the path in the JSON needs double backslashes (`\\`) or forward slashes (`/`):

```json
{
  "mcpServers": {
    "weather": {
      "command": "bundle",
      "args": ["exec", "ruby", "weather.rb"],
      "cwd": "C:\\ABSOLUTE\\PATH\\TO\\PARENT\\FOLDER\\weather"
    }
  }
}
```

Noor doubles her backslashes, and her teammate pastes in the output of `pwd`.